**Stale comments: four lines in a Claude Platform codebase that July 2026 made wrong**

A maintainer reading an older Python integration found these comments and corrected each one.

```python
# memories come back sorted because we pass order_by
```
This held no longer for Claude Managed Agents memory listings. With the `agent-memory-2026-07-22` beta header from July 2, 2026, `GET /v1/memory_stores/{memory_store_id}/memories` ignored both `order_by` and `order` and used a stable order defined by the server. Code needing its own order has to sort after fetching. Saved page cursors issued without the header were invalid with it, so adoption meant starting over at page one.

```python
# version is mandatory on agent updates
```
On July 22, 2026, `version` became optional when updating a Claude Managed Agents agent. The new comment should say why the code still sends it: a mismatch returns a 409 error and protects a concurrent edit, whereas an update without `version` is applied unconditionally.

```python
# mid-conversation system messages: beta header needed
```
A July 15, 2026 correction stated that no beta header was required for system messages placed partway through a conversation. It named Claude Opus 4.8, Claude Fable 5 and Claude Mythos 5, on the Claude API, Claude in Amazon Bedrock and Claude Models on Google Cloud (Google managed).

```python
# polish drafts via /v1/experimental/improve_prompt
```
That endpoint, along with `/v1/experimental/generate_prompt` and `/v1/experimental/templatize_prompt`, was given an August 17, 2026 retirement date on July 17, 2026, the same date that access to the legacy Console Workbench was set to end. Requests return an error after removal, so the call itself has to go.